A technical lead at an events agency is sketching how a live video call should appear on a client's site. Should the call run directly in the page, or inside a frame, and does it matter which domain serves that frame?

The "Web SDK Embedding" guide in the Zoom plugin, a partner-built Claude plugin in Anthropic's knowledge-work-plugins repository, sorts the choice into three options for embedding the Zoom Meeting SDK or Video SDK on the web:

| Option | Where the SDK runs |
|---|---|
| Same-origin | Loaded in the main page |
| iframe (same-origin) | In an iframe on the same domain |
| iframe (cross-origin) | In an iframe on a different domain |

Two questions separate the options: whether the SDK sits in an iframe at all, and, if it does, whether that iframe shares the parent page's domain. Answering both tells the lead which option her design uses.